**Ports in the startup checks: 53, 80 and 443 versus 53 alone**

The startup checks of a self-hosted Claude Managed Agents sandbox on Kubernetes stop it from starting if a blocked address is reachable. In `closed` and `gateway` egress modes they use these TCP ports:

| Target | TCP ports | Modes |
| --- | --- | --- |
| `1.1.1.1`, `2606:4700:4700::1111` | 53, 80, 443 | `closed`, `gateway` |
| Node and cloud DNS addresses | 53 | `closed`, `gateway` |
| Servers in the pod's `/etc/resolv.conf` | 53 | `closed` only |

The last row is the cluster DNS test, which a `gateway` sandbox does not run.